Publishers of tabletop games pay for a rules-explainer chatbot built on Claude Platform. Its developer has added a settings toggle labeled "don't store my data" and plans to show it to every publisher account.

That toggle amounts to offering zero data retention (ZDR), and it can't go to everyone by default. A platform first has to find out which of its own customers, whom Anthropic calls "end customers", are eligible. An end customer is eligible if it has a direct agreement with the platform and meets Anthropic's eligibility criteria.

The check applies only to certain models. On a model that it covers, each publisher who isn't eligible must stay on standard data retention. The developer therefore confirms whether the chatbot's models are covered, screens the publishers, and enables the toggle on those models only for the eligible ones.